An admin who wants to ask the same thing about model usage or cost more than once can keep it for later in Claude Enterprise. Questions and custom insights can be stored as templates and used again when future reports are run. The feature that answers these custom questions and holds the templates is smart reports, which Anthropic announced as generally available on October 28, 2026.